The Common Room plugin is a partner-built plugin in Anthropic's knowledge-work-plugins repository on GitHub. It connects Claude to Common Room's MCP server and adds ten skills for go-to-market (GTM) workflows. Those workflows include account research, contact research, call prep and follow-up, personalized outreach, prospecting and weekly briefings. According to its README, every output is grounded in real Common Room signal data.